# Troubleshooting: webhook events from an MCP Events subscription have slowed or stopped

**Applies to:** webhook subscriptions under the MCP Events extension (SEP-3415, created 2026-10-05, Final).

**First check.** Refresh the subscription with `events/subscribe` and look for `deliveryStatus` in the result. A server MAY attach this object when refreshing an existing subscription, so that delivery trouble shows up without a separate monitoring channel. It is optional, and some servers never send it, so client code has to work without it.

```jsonc
{
  "resultType": "complete",
  "id": "sub_a3f1c8e2b0d49f7e",
  "refreshBefore": "2026-02-19T17:00:00Z",
  "cursor": "cursor_xyz",
  "truncated": false,
  "deliveryStatus": {
    "active": false,
    "lastDeliveryAt": "2026-02-19T15:45:00Z",
    "lastError": "http_4xx",
    "failedSince": "2026-02-19T15:50:00Z",
  },
}
```

**`active` is `false`.** This field tells whether the server is delivering at present. A `false` value means repeated failures led the server to suspend retries, and the refresh you just made has switched delivery back on.

**`lastError` is set.** The value is always one of six categories that the server generates: `connection_refused`, `timeout`, `tls_error`, `http_4xx`, `http_5xx` or `challenge_failed`. Use it to diagnose connectivity or authentication problems with the endpoint. Do not expect your endpoint's response body, headers or status line here. The extension forbids them, because echoing them would let an attacker probe URLs of their choosing. When `events/subscribe` fails synchronously with `CallbackEndpointError`, the same categories appear in `data.reason`.

**`throttled` is `true`.** The server is rate-limiting outbound deliveries for this subscription. Events are late, not failing, so lower traffic indicates neither a quiet upstream nor a broken endpoint. An accompanying integer `retryAfterMs`, such as `60000`, hints at how long the limit should last. Both fields are optional.